**My reviewer insists on a timeout around the sync wait. Why?**

*I wrote a `while True` loop that waits for `session.files_synced` on our self-hosted Claude Managed Agents server. It passes every test I've run.*

Your reviewer is right. The server sends `session.files_synced` when it finishes copying a turn's outputs, and it sends nothing if the turn changed no outputs. A turn where the agent only replies in text, for example, would leave your loop spinning forever.

Cap the wait at something like 5 minutes. Reaching the cap is ambiguous, because the server might still be copying, so verify that you have every file before deleting the session. The event is in preview and needs the `self-hosted-files-2026-12-09` beta.